**Q: How does data-context-extractor document something like "customer" or "account"?**

It treats those as entities, and they have their own standard. In the data plugin of Anthropic's anthropics/knowledge-work-plugins repository, the data-context-extractor skill generates data analysis skills tailored to a company. Under its Reference File Standards, entity documentation should include six fields:

- **Entity Name**: what the entity is called
- **Definition**: what it represents in the business
- **Primary Table**: where to find the entity
- **ID Field(s)**: how to identify it
- **Relationships**: how it relates to other entities
- **Common Filters**: standard exclusions, such as internal and test

For "account", that would mean stating its business meaning, its main table, its identifying fields, its links to other entities and the records normally excluded.